**Briefing: the chDB plugin in the Claude marketplace**

chDB is a plugin listed in Anthropic's Claude plugin marketplace, the part of claude.com where plugins have their own listing pages. The address of the chDB listing is claude.com/marketplace/plugins/chdb. The name on the page is written chDB, with a lowercase "ch" and an uppercase "DB", while the URL uses the all-lowercase form `chdb`.

The listing marks chDB as "Anthropic verified". It also carries an entry labeled "Plugin source", accompanied by a "View source" link.

| Item | Detail |
|---|---|
| Plugin name | chDB |
| Where it is listed | Anthropic's Claude plugin marketplace on claude.com |
| Listing URL | https://claude.com/marketplace/plugins/chdb |
| Status label | "Anthropic verified" |
| Link on the listing | "View source", next to "Plugin source" |